The Compliance page in the Claude Console (`platform.claude.com/data-controls/compliance`) confirms that the Compliance API is on for a linked Claude Console organization with Enterprise Frontier Safeguards. A linked organization is a workload organization beneath a Claude Enterprise parent. On that page, the **Compliance API** toggle appears locked in the on position. The Admin API's Get Compliance Settings endpoint offers a programmatic check: call it with the organization's Console Admin API key, and the response has `state.type` set to `enabled`.